**`headersHelperTtlSec` and `headersHelperRefreshBufferSec`**

These two keys on a `managedMcpServers` entry in Claude Desktop on 3P control the timing of the headers helper, the executable that prints a server's request headers. `headersHelperTtlSec` is the number of seconds the returned headers stay valid, and it defaults to 300. `headersHelperRefreshBufferSec` is the number of seconds before expiry that the helper re-runs, and it defaults to 60. Set the buffer above the helper's typical runtime.

```json
{
  "name": "ticketing",
  "transport": "http",
  "url": "https://tickets.example.corp/mcp",
  "headersHelper": "/opt/corp/bin/corp-sso-token",
  "headersHelperTtlSec": 900
}
```